Client authentication in Sign in with Claude (a Claude Platform beta) is how your app identifies itself to `auth.claude.com`, and it comes in three forms. An app using a client assertion, a short-lived JWT from its identity provider, sends `client_assertion` plus `client_assertion_type`, whose value the Python examples store as a constant:

```python
JWT_BEARER = "urn:ietf:params:oauth:client-assertion-type:jwt-bearer"
```

An app with a client secret replaces both fields with `client_secret`. A public client has no assertion, so it drops both fields and the function that reads the assertion file.